**Q: Imports and connect code for a test client against a stdio MCP server, TypeScript SDK v2?**

Two import paths are involved. `Client` comes from `@modelcontextprotocol/client`, while `getDefaultEnvironment` and `StdioClientTransport` come from `@modelcontextprotocol/client/stdio`. Create the client with a name and a version, then connect it through a transport that runs the built server as a child process with `node dist/index.js`:

```typescript
import { Client } from "@modelcontextprotocol/client";
import { getDefaultEnvironment, StdioClientTransport } from "@modelcontextprotocol/client/stdio";

const client = new Client({ name: "smoke-test", version: "1.0.0" });
await client.connect(
  new StdioClientTransport({
    command: "node",
    args: ["dist/index.js"],
    env: { ...getDefaultEnvironment(), EXAMPLE_API_KEY: process.env.EXAMPLE_API_KEY ?? "" }
  })
);
```

This is the smoke-test pattern from the SDK v2 guide in Anthropic's mcp-builder skill. The `env` field passes the server's own variables explicitly.